From his office workstation, researcher Ilya wants Claude to tell the session on his lab machine to rerun an analysis. His workaround has been to make the lab session speak first so that the office one can reply.

Claude Code 2.1.225, released August 8, 2026, made that unnecessary. `SendMessage`, the tool sessions use to message each other, gained the ability to open a conversation by name with your Remote Control sessions on other machines. `ListAgents`, which discovers sessions, showed them as `name [ref]`.

The release also added a safeguard. A Remote Control recipient you had already confirmed was never swapped for a same-named session on the local machine when its own list couldn't be checked. Ilya can ask Claude to message the lab session by name, provided it is one of his Remote Control sessions.